`oid` is the claim that the default Anthropic federation rule matches in a v2.0 Microsoft Entra token. It holds a managed identity's object ID, so it authorizes that one identity to reach the Claude API. The alternative, `azp`, holds the calling identity's client ID and authorizes every workload that shares one app registration. For a managed identity the two are equivalent, because its `azp` is unique to it.